Running a report, troubleshooting a deal, or configuring inventory in PubMatic can be done by writing conversational prompts to Claude. The setup requires linking a PubMatic account to Claude, after which campaigns, deals, reporting, and inventory can be managed in natural language, within the tools that the account is entitled to use. The integration that provides this is the PubMatic MCP connector, where MCP stands for Model Context Protocol, and it appears in the Claude marketplace under the name PubMatic.